**Q: I'm pulling the new task's ID out of the `TaskCreate` input in my Claude Agent SDK app, and it's never there. Which input key is it under?**

None of them. The assigned task ID isn't part of the `TaskCreate` tool input, which holds fields such as `subject` and `activeForm`. The ID arrives later, on the user message that carries the matching `tool_result` block. Read it as `task.id` from that message's `tool_use_result` field. Match the result to the original call by comparing the `tool_result` block's `tool_use_id` with the `tool_use` block's `id`. In TypeScript, once you have the matching user message:

```typescript
const out = message.tool_use_result as { task?: { id: string } };
const taskId = out?.task?.id;
```

Without this step, you can't match later `TaskUpdate` calls, which refer to tasks by ID, back to the tasks that were created.